**Repair orders nobody wants anymore**

A bike-share operator's agent files repair orders through a custom tool. A dispatcher interrupts it, and the developer simply ignores the calls that were pending.

Those calls come from the threads of a workflow run, the background multi-agent job in Claude Managed Agents (beta). After a `user.interrupt`, they might still wait on the client, and each one needs an answer. A call that asks for confirmation is cancelled by denying it. An allowed custom tool call is cancelled with a result whose `is_error` is `true` and whose `content` gives the reason. In Python, where `event` is the allowed `agent.custom_tool_use` event:

```python
client.beta.sessions.events.send(
    session_id,
    events=[{
        "type": "user.custom_tool_result",
        "custom_tool_use_id": event.id,
        "is_error": True,
        "content": [{"type": "text", "text": "Dispatcher cancelled this repair order."}],
    }],
)
```

A denial is a `user.tool_confirmation` event with `tool_use_id` set to the call event's `id` and `"result": "deny"`.